**A conversation between two engineers about a growing Claude support bot**

**Priya:** Our insurance bot on the Claude API started with quotes. Now product wants policy lookups and cancellations. I drafted a routing layer.

**Marcus:** The architecture is allowed to grow with the bot, but I'd look at the less exhaustive options before adding layers. How much prompt engineering have we done since launch?

**Priya:** Very little.

**Marcus:** Then start there and make sure the current prompts are giving us everything they can. We can also add tools to the prompt, meaning functions that Claude can call, like one that fetches policy details. Those additions can include prompt chains. We try that and see whether we get the functionality we need.

**Priya:** When would my routing layer make sense?

**Marcus:** If the tasks become incredibly varied. At that point we might consider a separate intent classifier, which is a step that works out what the customer wants from the initial query. We'd build a decision tree that sends the query through the classifier and then into a specialized conversation, and each of those conversations has its own system prompt and set of tools.

**Priya:** What's the cost?

**Marcus:** One additional call to Claude, and that can increase latency.

**Priya:** I also wanted to try a more advanced model, but its base latency is higher.

**Marcus:** Streaming may help there. Because the text shows up progressively, longer processing times weigh less on the customer, and in some cases that makes the more advanced model workable.